When a Claude Code skill accumulates long explanations and executable scripts, that heavy material should move into side files in the skill's folder. Claude reads a linked reference file only when it needs the detail, and it runs scripts without loading their contents into context. What remains is a short description of what to do, and that lean remainder is what `SKILL.md` should contain.